When a run of a deployment (a configured agent instance) fails, the Anthropic Terraform provider, currently a public beta, has named variants for reporting the error. Six of them are `vault_not_found_error`, `vault_archived_error`, `workspace_archived_error`, `skill_not_found_error`, `session_resource_not_found_error` and `unknown_error`. None of the six has any nested field listed on the reference page, and they are only part of the full set. They sit under the read-only `paused_reason.error.error` attribute of the `anthropic_beta_deployment` resource.